# Design Note: Repository Layout for Claude Managed Agents Resources

## Approach

Our Managed Agents definitions live in the repository and are synced with `ant apply` from the Anthropic `ant` CLI (version 2.18.0 or later). This is the recommended flow for agents, environments, skills, memory stores, vaults and deployments. Each resource gets one file, or one directory in the case of a skill. A run prints a plan, creates or updates what differs, and stores every resource's ID in `claude-lock.json`.

```
agents/summarizer.md
environments/cloud.yaml
skills/pr-summary/SKILL.md
memory_stores/notes.yaml
vaults/team.yaml
deployments/nightly.md
claude-lock.json
```

## File formats

- **Agents** are Markdown. Frontmatter carries settings such as `name`, `model` and `tools`, and the body is the system prompt.
- **Deployments** are Markdown too, with a different split. Frontmatter is the deployment create body, and the text below it is the message that starts each run.
- **Environments** are YAML holding the environment create body, for instance `name: summarizer-env` with `config: {type: cloud, networking: {type: limited, allow_package_managers: true}}`.
- **Skills** are directories with `SKILL.md` at the root.
- **Memory stores** are YAML files.
- **Vaults** are YAML limited to `display_name` plus metadata. The file describes the container and never contains a credential.

## Ongoing sync

`claude-lock.json` is generated by the tool and committed alongside the definitions. Once it exists, a bare `ant apply` with no file arguments reconciles all the files that the lock file already tracks, so routine edits to a prompt or a configuration need no list of paths.